`location_hierarchy` and `location_settings` are two resource names in Zoom's granular OAuth scopes for Zoom Rooms. The first covers the location structure, read with `zoom_rooms:read:location_hierarchy` and updated with `zoom_rooms:update:location_hierarchy`. The second covers location settings, read with `zoom_rooms:read:location_settings` and updated with `zoom_rooms:update:location_settings`. In the Zoom plugin's scopes reference, each of these four takes an `:admin` or `:master` suffix.